**How wording shapes what Claude does**

Current Claude models, including Claude 4.6 and later models, are trained to follow instructions precisely, so the words of a request matter. Asked "Can you suggest some changes to improve this function?", Claude will sometimes return suggestions and leave the file alone, even when the developer wanted edits. "Change this function to improve its performance." names an action, and Claude makes the change. Explicit direction to use specific tools helps for the same reason.

Stating the goal also pays off in visual work. These models build presentations, animations and visual documents and usually deliver something usable on the first attempt. Results are best when the prompt asks for design quality outright:

```text
Create a professional presentation on [topic]. Include thoughtful design elements,
visual hierarchy, and engaging animations where appropriate.
```

An application cannot control how its users phrase things, but its system prompt can set a default. A block in `<default_to_action>` tags can tell Claude to implement changes instead of only proposing them, to infer the most useful likely action when intent is unclear, to look up missing details with tools instead of guessing, and to judge whether a tool call such as a file edit or read is intended.

Explicit wording is different from forceful wording. Claude Opus 4.5 and Claude Opus 4.6 respond more strongly to the system prompt than previous models did. A line such as "CRITICAL: You MUST use this tool when...", written to stop tools or skills from being used too rarely, can make these two models use them too often. "Use this tool when..." is the softer replacement.